**Level 3 retrieval scores in the Claude Cookbook RAG guide**

Level 3 of the Claude Cookbook guide "Retrieval augmented generation" (published July 2, 2024) combines summary indexing with re-ranking by Claude. In the recorded run, this pipeline finished its 100-item retrieval evaluation with an average precision of 0.4367, an average recall of 0.6933 and an average Mean Reciprocal Rank (MRR) of 0.8650. That run used Claude 3 Haiku for generation and Claude 3.5 Sonnet as the judge, so a re-run on current models should be expected to give different absolute values.